A developer is testing a Claude Code plugin that books meeting rooms over MCP. She needs one fake tool that always fails and another that remembers earlier bookings.

Mock files in Claude Code plugin evals (`claude plugin eval`) cover both through frontmatter. A mock is a `<tool>.md` file under `mocks/<server>/`. Its `type` defaults to `fixed`, which returns the body as written. Adding `error: true` (default `false`, `fixed` only) returns the body as a tool error:

```markdown
---
error: true
---
Calendar service unavailable
```

With `type: agent`, the body becomes instructions for the judge model, which acts as the server for the run and sees earlier calls as history:

```markdown
---
type: agent
abort_when: Claude tries to book a date in the past.
---
Track bookings and reject a room already taken.
```

The `abort_when` key is `agent` only and unset by default. It is prose listing the only conditions under which the agent may abort the run.